**Case analysis: League's decision to skip the AI bake-off**

Enterprises usually hold a formal head-to-head evaluation, often called a bake-off, spending weeks pitting tools against each other before committing. The healthcare company League declined to do this when it chose Claude, according to Anthropic's case study on the company.

**The trigger.** In December a new generation of Claude models arrived, and League teams that had been experimenting saw a step change in what agents could carry.

**The reasoning.** Jordan Christensen, League's SVP of Data and AI Engineering, argued that a comparison would go stale immediately. "The pace of change is so fast that your bake-off is going to be wrong as soon as you finish the bake-off," he said. "We'd rather pick the direction we believe in and go deep."

**A later release.** Christensen cited Claude Fable 5 as an example of new releases that changed his work. "I went into Fable the day it came out and started using it, and I was unlocked even further," he said, adding, "It was really changing the way that I was working."

**How use spread.** The case study puts Claude adoption at League at 98%, compared with about 80% at the start of the company-wide rollout in March 2026. Outside engineering, no mandate was needed. The chief operating officer scheduled Claude to run tasks overnight, and when the results appeared in Slack, the most common reply was a request for access. The finance team went on to automate more than 60 of its processes and built most of that automation itself. Designers began shipping UI fixes directly by asking Claude to open the pull requests.